# Model traffic and control traffic in Claude Code self-hosted environments

A self-hosted environment runs Claude Code cloud sessions on infrastructure you operate, through a runner process you deploy. The feature is in public beta on Team and Enterprise plans. When an organization needs model requests to pass through its own AWS or Google Cloud account, it can configure the runner for Amazon Bedrock or for Google Cloud's Agent Platform, formerly Vertex AI. Sessions started by that runner call the model in the organization's account, using the organization's cloud credentials.

This moves the model requests only. The runner continues to poll Anthropic for sessions, and every session continues to send its event stream to `api.anthropic.com`. That stream includes prompts, responses and tool results. The plan requirement and the Zero Data Retention exclusion for self-hosted environments remain in force.

The provider is selected by environment variables on the runner. Amazon Bedrock takes `CLAUDE_CODE_USE_BEDROCK=1` and `AWS_REGION`. Agent Platform takes `CLAUDE_CODE_USE_VERTEX=1`, `CLOUD_ML_REGION` and `ANTHROPIC_VERTEX_PROJECT_ID`. Exactly one provider's set belongs wherever the runner's other variables live, such as a container spec or service unit, and the runner must be restarted afterward. For on-demand runners, the variables go on the workload that the `spawn-runner` hook starts.

Consistency across the fleet matters because of how routing works. The unit of routing is the environment, never an individual runner, and a session that is requeued or resumed may land on a different runner than before. All runners in one environment should therefore carry the same configuration.

The network must permit the new path as well. The provider's endpoints have to be allowed through your egress rules. A blocked path can be slow to surface, since Claude Code can retry for hours before the session displays an error.